After adding several tools and resources to a Python server for a logistics team, Dmitri wants to ship a ready-made set of instructions too. He assumes this will mean learning a completely different mechanism.

It doesn't. In a Python Model Context Protocol (MCP) server, prompts (pre-written instruction templates that clients can use) follow a decorator pattern similar to the one for tools and resources. He places `@mcp.prompt` with a `name` and a `description` directly above the function that builds the prompt:

```python
from mcp.server.fastmcp.prompts import base

@mcp.prompt(
    name="summarize_manifest",
    description="Summarizes a shipping manifest."
)
def summarize_manifest(
    doc_id: str = Field(description="Id of the manifest")
) -> list[base.Message]:
    return [base.UserMessage(f"Summarize the manifest with id {doc_id}.")]
```

Here `mcp` is his server object. The decorator marks the function as a prompt, and the function returns the list of messages meant for Claude.